Writing a tool definition from scratch is unnecessary when the aim is to let Claude Fable 5.1 request an enlarged crop of part of an image and check fine details. A working definition already exists in the Claude cookbook. Anthropic publishes it as the crop tool recipe, found at https://platform.claude.com/cookbook/multimodal-crop-tool, and it suits vision work on dense charts and similarly complex visual inputs.